**Glossary: five terms behind tool-input streaming in the Claude API**

**Tool input.** The arguments Claude generates when it calls a user-defined tool, meaning a tool that the developer describes with a name, a description and a JSON Schema.

**`input_json_delta`.** The stream event that carries a fragment of tool input. For one tool call, a streamed response sends `content_block_start`, then a series of `input_json_delta` events, then `content_block_stop`.

**Buffering.** The Claude API's default treatment of tool input. Each parameter is held back until Claude has finished generating it and the API has validated it, and only then do its `input_json_delta` events go out. The wait grows with the argument: a parameter of 20K tokens leaves the stream silent for several minutes.

**Eager input streaming.** The per-tool remedy for that silence, enabled by adding `eager_input_streaming: true` to a tool's definition. Buffering is turned off for that tool, so fragments are sent as Claude produces them. The first one shows up immediately, and the fragments are longer. Event names and order stay exactly as listed above. Two things change: when the input arrives, and the API's validation guarantee, which that tool gives up.

**`strict: true` with eager streaming.** A combination with its own rule on Claude Opus 5.6 and Claude Sonnet 5.6. On those two models, a tool that sets both `strict: true` and `eager_input_streaming: true` still has its input checked, and the input can arrive in one piece at the end instead of trickling in. A developer who sets both flags there should not count on early fragments.